**`mode: "best_effort"` for the refusal credit token**

`mode: "best_effort"` is the mode that the Claude SDKs' client-side refusal fallback middleware (beta) uses when it sends a credit token. The credit token comes with a refusal under the `fallback-credit-2026-07-01` beta, and the middleware includes it on the retry to the fallback model. In this mode, a token that fails doesn't cause the retry to fail.